An IT administrator at an architecture firm on Claude Enterprise is building an adoption report. It needs this morning's activity and a 2025 baseline. The beta Usage and Cost Analytics endpoints (`/v1/organizations/analytics/usage` and `/v1/organizations/analytics/cost`) don't suit either read, so the administrator considers the older reports under the same path.

Switching won't help. On Claude Platform, the Claude Enterprise reports `usage_report`, `cost_report`, `user_usage_report` and `user_cost_report` under `/v1/organizations/analytics/` are legacy, and they share the newer endpoints' limits:

- The earliest date is 2026-01-01.
- The lookback is 456 days.
- Data is delayed by 4 to 24 hours.

They are therefore no use for same-day or pre-2026 reads. The administrator can build on the newer endpoints with a `read:analytics` key, pick a baseline inside the allowed window, and report only up to `data_refreshed_at`, which marks where complete data ends.